**Choosing who updates Claude Desktop**

An organization on a Team or Enterprise plan can let Claude Desktop update itself or hand version control to its mobile device management (MDM) tool. If IT provisions the app once and wants it to self-update afterward, no policy is needed. If the MDM tool is in charge of versions, automatic updates should be switched off with the Boolean key `disableAutoUpdates`, which defaults to false. Enterprise plan owners also find this control in Organization settings (beta).